**Change ticket: let the platform lead request more capacity on Claude Platform on AWS**

**Background.** Our organization began on the Start tier, as all new Claude Platform on AWS organizations do. Usage tiers are fixed steps, and a higher one lifts rate limits and the monthly spend cap at once. An organization can move up automatically as paid AWS Marketplace invoices accumulate, or it can ask. We want to ask.

**Rejected option.** An AWS quota increase would not help, because Anthropic manages these rate limits directly.

**Route.** Noor signs in to the Claude Console with the Admin role and uses **Request higher limits** at `platform.claude.com/spending/rate-limits`. The form is unavailable to organizations with HIPAA readiness, Zero Data Retention (ZDR), or customer-managed encryption keys (CMEK), and we have none of these. Our Anthropic account representative or Anthropic support is the fallback, open to any organization.

**IAM change.** Noor's role currently allows `List*` and `Create*` only on this resource:

```text
arn:aws:aws-external-anthropic:us-west-2:123456789012:workspace/wrkspc_01AbCdEf23GhIj
```

A workspace ARN cannot grant account-scoped actions. Add a statement with `"Resource": "*"` that allows `aws-external-anthropic:ListAccountRateLimitIncreaseRequests` and `aws-external-anthropic:CreateAccountRateLimitIncreaseRequest`. Attaching `AnthropicFullAccess` would also grant both. For other AWS managed policies, only the policy document shows whether they do.

**Execution.** Noor completes all fields, using rough estimates where exact numbers are missing, and clicks **Send request**. The form accepts one request per organization every 24 hours, so nobody should send a trial request first.

**Verification.** Watch the single address entered in **Contact email**, where Anthropic support replies after its review. Do not use the page badge as evidence. It reads **Custom tier** for all Claude Platform on AWS organizations and reveals nothing about the actual tier.